**Comparison: Laravel Boost's Workflows and Its Example Prompts**

The Claude marketplace listing for Laravel Boost, a Laravel toolkit plugin that runs as an MCP server connecting Claude to a Laravel application, describes the plugin in two ways. One is a set of common development workflows for which it offers context-aware help, integrating directly with the project through Artisan commands (those beginning `php artisan`). The other is a set of sample requests, since the plugin is used by asking Claude for help with Laravel-specific tasks. The two sets can be read side by side.

- **Schema migrations.** The closest sample request is "generate a migration for a posts table with title and content columns".
- **Route management.** The matching request is "set up API routes for a resource controller".
- **Eloquent database queries.** The one request that mentions Eloquent concerns a model: "create an Eloquent model with relationships".
- **Framework-specific code generation.** The migration and model requests above both ask Claude to generate or create something specific to Laravel.

One sample request corresponds to the Artisan integration itself more than to any of the four named workflows: "run artisan commands to clear cache and optimize the application".

Across these tasks, the listing claims that running Laravel Boost as an MCP server makes real-time assistance possible while a developer is coding, and that the assistance covers Laravel's conventions and best practices. The install count displayed on the same listing was 21,924.